Only the things actually tried each round, shown in sequence, belong in a plot of hillclimb progress, where a hillclimb means improving a Claude app against an eval through successive rounds of changes. Drawing such a plot is a choice and a results page is complete without one. This is the rule for the chart on any custom hillclimb results page made in addition to `report.html`.